A stream's final `Message` in the Claude API C# SDK holds four things: the content, the tool inputs, the stop reason and the usage. The SDK constructs this object, so application code should not assemble it from deltas, the incremental events of the stream. One way to receive it, given a `MessageCreateParams` named `parameters`:

```csharp
Message message = await client.Messages.CreateStreaming(parameters).Aggregate();
```

When events are handled as well, `aggregator.Message()` on a `MessageContentAggregator` returns it after the loop.